Members of a gym chain leave comments at a kiosk, and the front desk wants the gist before the member reaches the door. The developer needs one complete, fast Python call to the Claude API that prints only the summary.

This request pairs Claude Haiku 5.5, the model with the fastest response times for speed-critical work, with low effort:

```python
import anthropic

client = anthropic.Anthropic()

message = client.messages.create(
    model="claude-haiku-5-5",
    max_tokens=1024,
    output_config={"effort": "low"},
    messages=[
        {
            "role": "user",
            "content": "Summarize this customer feedback in 2 sentences: [feedback text]",
        }
    ],
)
print(next(block.text for block in message.content if block.type == "text"))
```

Effort is Claude Haiku 5.5's main control for speed and cost, and `low` is its cheapest, fastest level. Setting `max_tokens` to 1024 leaves room for thinking. The last line walks through `message.content` and selects the first block whose type is `"text"`, choosing by type instead of by position.